**Investigating a request that stays declined**

A developer rewords a refused Claude API request, sends it again, and gets another refusal. At that point Anthropic support can be contacted, and the message should carry the request ID. During the investigation it also helps to know which category the refusal fell under and which model actually served the request. Both pieces of information are available in the request's span, which is provided by API tracing.